**Q: Which headers do I need for Custom UI mode in the Zoom Meeting SDK on Windows?**

The Custom UI example in the partner-built Zoom plugin of anthropics/knowledge-work-plugins requires four headers from `customized_ui/`. `zoom_customized_ui.h` provides `CreateCustomizedUIMgr()`. `customized_ui_mgr.h` provides `ICustomizedUIMgr` and `ICustomizedUIMgrEvent`. `customized_video_container.h` covers `ICustomizedVideoContainer` and the video elements, and `customized_share_render.h` covers `ICustomizedShareRender`. Alongside those, the example includes `windows.h`, `cstdint`, `zoom_sdk.h` and `meeting_service_interface.h`, followed by the audio and participants headers.

```cpp
#include <windows.h>
#include <cstdint>
#include <zoom_sdk.h>
#include <customized_ui/zoom_customized_ui.h>
#include <customized_ui/customized_ui_mgr.h>
#include <customized_ui/customized_video_container.h>
#include <customized_ui/customized_share_render.h>
#include <meeting_service_interface.h>
#include <meeting_service_components/meeting_audio_interface.h>
#include <meeting_service_components/meeting_participants_ctrl_interface.h>
```